A student who wants to read or hand-edit their settings for Anthropic's law-student plugin can open a plain text file at `~/.claude/plugins/config/claude-for-legal/law-student/CLAUDE.md`. This file is the practice profile. It is brief, since it describes a single person, and its structure comes from the template stored at `${CLAUDE_PLUGIN_ROOT}/CLAUDE.md`. The skill that produces it is `cold-start-interview`, part of the law-student plugin in the claude-for-legal repository.